**Q: I have an ask rule on plain `Bash` in Claude Code so that I review every shell command, yet some went through without a prompt. Is the rule broken?**

The rule may be fine. Check whether `sandbox.autoAllowBashIfSandboxed` is `true` in your settings. That key lets Claude Code run sandboxed Bash commands without a permission prompt, and under it sandboxed commands can skip a bare `Bash` ask rule, meaning one that names just `Bash` with no command pattern.

This skip applies outside plan mode and auto mode, so those two permission modes are the exceptions.

Setting the key to `false` sends sandboxed commands through the regular permission flow:

```json
{
  "sandbox": {
    "enabled": true,
    "autoAllowBashIfSandboxed": false
  }
}
```